Kwame builds a Claude-powered helper for a bike repair shop. He tested it with generic trivia and a handful of deliberately brutal edge cases, yet the results told him little about how it handles what customers really ask, which is mostly flat tires and brake adjustments.

His test set needs to look like his traffic. The Claude Cookbook recipe "Building evals" (March 3, 2024) advises making an eval, the set of scored test questions used to measure a model offline, specific to your task whenever possible. It also recommends that the distribution in the eval roughly match real life in two respects: the kinds of questions and how difficult they are. For Kwame, that means dropping the trivia, filling the set with bike repair questions, and keeping easy and hard ones in about the proportion he sees from real customers.